**Listing a memory store with AWS credentials**

An AWS access key ID, secret access key, session token, region and workspace ID, together with the store's ID, are the inputs for reading a memory store's contents with an AWS-signed request:

```bash
curl https://aws-external-anthropic.$AWS_REGION.api.aws/v1/memory_stores/$MEMORY_STORE_ID/memories \
    -H 'anthropic-version: 2026-10-21' \
    -H 'anthropic-beta: agent-memory-2026-07-22' \
    --aws-sigv4 "aws:amz:$AWS_REGION:aws-external-anthropic" \
    --user "$AWS_ACCESS_KEY_ID:$AWS_SECRET_ACCESS_KEY" \
    -H "x-amz-security-token: $AWS_SESSION_TOKEN" \
    -H "anthropic-workspace-id: $ANTHROPIC_AWS_WORKSPACE_ID"
```

The region appears twice, once in the hostname and once in the signing string. This is the form that the beta List Memories endpoint takes on Claude Platform on AWS.